Seven platforms accept direct prompts to Claude models, and they fall into groups by provider. Three belong to the AWS family: Amazon Bedrock, Amazon Bedrock (bedrock-runtime) and Claude Platform on AWS. Two are on Google Cloud: Claude Models on Google Cloud (Anthropic managed) and Claude Models on Google Cloud (Google managed). Microsoft Foundry and the Claude API complete the list. The feature shared by all seven is the Messages API, which suits custom agent loops and fine-grained control.